Prompt evaluations is the fourth of the five courses in the order that Anthropic suggests for its anthropics/courses GitHub repository. Three courses come before it: Anthropic API fundamentals, the Prompt engineering interactive tutorial, and Real world prompting. One course comes after it, Tool use. Prompt evaluations teaches how to write production evaluations that measure the quality of prompts.